**Pairing session: hunting an authentication error that isn't a typo**

Two engineers are looking at a Claude Managed Agents (beta) session on the Claude API. Its Model Context Protocol (MCP) server keeps producing `mcp_authentication_failed_error`.

**Rena:** I found it. The agent's `url` is `https://Tickets.example.com:8443/mcp/`, and the vault credential's `mcp_server_url` is `https://tickets.example.com/mcp`. The capital T and the slash differ.

**Omar:** Neither matters. Both URLs get normalized before matching: scheme and host go to lowercase, and trailing slashes and default ports are dropped.

**Rena:** Then the port is dropped too?

**Omar:** Only a default port would be, and 8443 isn't one. A non-default port prevents a match, as does a different path or subdomain.

**Rena:** So the server never saw our credential.

**Omar:** Right. With no matching credential in the vault, the platform attempts the connection unauthenticated. This server requires authentication, so we got the error.

**Rena:** I had assumed that error always meant a revoked token.

**Omar:** That would be the case where the server rejects the credential from the attached vault. A missing match on a server that requires authentication is the second case, and a failed OAuth token refresh is the third.

**Rena:** When does the session try the server again?

**Omar:** On its next transition from `session.status_idle` to `session.status_running`. That is the moment a failed MCP connection is retried.

**Rena:** Then I'll register the credential with port 8443 in `mcp_server_url`, so that it refers to the server the agent declares.